Having already set up another of Anthropic's claude-for-legal plugins, a clinic director would rather not describe her organization a second time. The legal-clinic plugin's cold-start-interview skill looks for a company profile that the legal plugins share:

```
~/.claude/plugins/config/claude-for-legal/company-profile.md
```

If it exists, the skill tells Claude to read it and show a one-line confirmation: "You're [name], [practice setting], at [company], [industry], operating in [jurisdictions]. Right? (Or say 'update' to change the shared profile.)" Once she confirms, the company questions are skipped and the plugin-specific ones begin. If no profile exists, Claude is told to ask the company questions and save the answers using the template at `references/company-profile-template.md` in the plugin root, so that the other legal plugins can read them and skip those questions.